The `video-sdk/windows` skill of the Zoom plugin for Claude, found in Anthropic's `knowledge-work-plugins` repository, lists what the Zoom Video SDK for Windows offers. Among its features are full video session control and raw audio/video capture, with PCM and YUV I420 as the named formats. The list also includes raw media injection, meaning virtual audio and video, along with cloud recording and live streaming.